**The `DELETE FROM store_config` statement in an upgrade**

This SQL statement removes the key that signs workers' tokens in self-hosted Claude Managed Agents, and the new release creates another when it starts:

```sql
DELETE FROM store_config WHERE key = 'worker_token_key';
```

Run it if you rotated the encryption key over a possible leak, since anyone holding the earlier key and an old backup can still sign those tokens. The moment for it is during the upgrade, right after the database backup, with every server stopped. Past the upgrade already? Stop running work, stop the servers, run the statement, and start the new release again.